Sessions started from a Claude Managed Agents deployment run in an environment, draw stored credentials from vaults, get events right after they are created, and have resources attached. Terraform can read all of this, although the resource list leaves out write-only credentials when echoing the input. The matching read-only attributes are `environment_id`, `vault_ids`, `initial_events` and `resources` on `anthropic_beta_deployment`, in the public beta Anthropic Terraform provider.

```hcl
output "session_inputs" {
  value = {
    vault_ids = data.anthropic_beta_deployment.example.vault_ids
    resources = data.anthropic_beta_deployment.example.resources
  }
}
```